`option.WithOpenTelemetryConversationID` sets an OpenTelemetry conversation ID in the Anthropic Go SDK. It can be used as a request option, meaning an option passed to one call. It takes the ID as a string and follows `ctx` and `params` in the arguments to `client.Messages.New`, as with the ID `"conv_42"` below.

```go
message, err := client.Messages.New(ctx, params, option.WithOpenTelemetryConversationID("conv_42"))
```